Two teammates maintain twin versions of a volunteer-shift signup agent on `claude-opus-4-8`, one in Python and one in TypeScript. Both browsers close pop-up alerts automatically and block off-site redirects, and both developers need to tell Claude when that happens.

The browser toolset in the Claude SDKs (beta) has an entry for each event. They go into `state_changes`, the list of changes in the state report that a driver returns from `_browser_state` (`browserState` in TypeScript).

In Python, the entries are objects:

```python
anthropic.tools.browser.BetaNavigationRefused()
anthropic.tools.browser.BetaDialogDismissed(kind=..., message=...)
```

In TypeScript, they are plain literals:

```typescript
{ type: "navigation_refused" }
{ type: "dialog_dismissed", kind, message }
```

The driver adds one refused-navigation entry per navigation its request hook blocked, and one dismissed-dialog entry, with its kind and message, per native dialog it closed. The SDK doesn't hide local paths in that message.